**Signing in to Google Cloud from GitHub without a stored key**

Camille, a site reliability engineer, was about to save a permanent Google Cloud credential in her repository so that Claude could run there. She would rather give the workflow temporary, tightly limited access.

Claude Code GitHub Actions reaches Google Cloud's Agent Platform through Workload Identity Federation, which trusts the OpenID Connect (OIDC) token GitHub issues to the workflow. In a project dedicated to Claude Code, Camille:

1. Creates a Workload Identity Pool with a GitHub OIDC provider whose issuer is `https://token.actions.githubusercontent.com`.
2. Adds an attribute condition limiting the pool to her repository.
3. Creates a dedicated service account with a custom role holding only `aiplatform.endpoints.predict`.
4. Allows the pool to impersonate that account.

She stores the provider's full resource name as the repository secret `GCP_WORKLOAD_IDENTITY_PROVIDER` and the service account's email address as `GCP_SERVICE_ACCOUNT`.